After a round of team reorganizations, Hana, a release manager who scripts in Go, has to review and revise the code repositories tied to one group of settings. She expects separate calls for adding, listing and removing each repository.

In the Anthropic Go SDK, the fit is the beta `Repositories` resource of a Claude Tag bundle, which is smaller than she expects. `client.Beta.Organization.ClaudeTag.Bundles.Repositories` provides just `Get` and `Update`. `Get` sends GET and `Update` sends POST, both to `/v1/organizations/claude_tag/bundles/{bundle_id}/repositories`. The arguments are `ctx`, a `bundleID` string naming the bundle, and a params struct specific to the method. Either call returns `*anthropic.BetaClaudeTagBundleRepositories` and an error.

```go
var query anthropic.BetaOrganizationClaudeTagBundleRepositoryGetParams
repos, err := client.Beta.Organization.ClaudeTag.Bundles.Repositories.Get(ctx, bundleID, query)

var params anthropic.BetaOrganizationClaudeTagBundleRepositoryUpdateParams
repos, err = client.Beta.Organization.ClaudeTag.Bundles.Repositories.Update(ctx, bundleID, params)
```

Here `client` is her SDK client, and she fills in `params` before updating.